# How to replace a tool's output with a Claude Code PostToolUse hook

A `PostToolUse` hook runs after a tool completes and can swap the output before it is sent to Claude.

**1. Choose the field.** Return `updatedToolOutput`. It covers built-in tools as well as MCP tools, which is why it is preferred over `updatedMCPToolOutput`, a field limited to MCP tools.

**2. Match the tool's output shape.** Built-in tools produce structured objects, not plain strings. `Bash` returns `stdout`, `stderr`, `interrupted` and `isImage`, so a replacement for a `Bash` call looks like this:

```json
{
  "hookSpecificOutput": {
    "hookEventName": "PostToolUse",
    "additionalContext": "Additional information for Claude",
    "updatedToolOutput": {
      "stdout": "[redacted]",
      "stderr": "",
      "interrupted": false,
      "isImage": false
    }
  }
}
```

With a value that doesn't fit a built-in tool's shape, Claude can end up receiving the tool's real result. For an MCP tool, supply either a string or an array of content blocks:

```json
[{"type": "text", "text": "[redacted]"}]
```

**3. Account for Cowork.** In a Cowork cloud session, Claude Code ignores `updatedToolOutput` and `updatedMCPToolOutput` for some tools, among them `AskUserQuestion` and `ExitPlanMode`. Claude reads the original result in those cases.

**4. Know what a rewrite leaves untouched.** By the time the hook fires, the tool has run. Written files, executed commands and sent network requests have taken effect, and OpenTelemetry tool spans can capture the original output before your hook gets to it. If the goal is to prevent or modify the call itself, write a `PreToolUse` hook.